Keiko keeps two Claude Code terminals open on her laptop, one for a backend service and one for its client. Her company reaches Claude through Bedrock, and she has been copying findings from one window and pasting them into the other.

Cross-session messaging replaces that copying. It is built on two tools, `SendMessage` and `ListAgents`, and lets one session message another. Claude Code 2.1.248 (August 27, 2026) added it for sessions on the same machine on Bedrock, Vertex and Foundry, and for sessions where telemetry is disabled.

After confirming with `claude --version` that she has 2.1.248 or later, Keiko can ask Claude in the backend session to pass its findings to the client session. The addition covered sessions on the same machine, which matches her two terminals.